A fund administrator asks for a list of outside wallets that her team has not named yet, and the search returns nothing. She suspects a broken connection.

An empty result is an edge case covered by the `tres-export-3rd-party-contacts` skill in the TRES Finance plugin for Claude Code. The skill fetches addresses through the `accountTxsSummary` query with `identificationState: "UNIDENTIFIED"`, which returns only external counterparty addresses that have not been named. If no such addresses are found, the skill tells Claude to say so to the user.

The likely explanation is that all counterparty addresses are already in the TRES contacts list. The skill gives this as the probable meaning of an empty result, not a certain one. For the administrator, it most likely means that earlier labeling already covered every counterparty in her transactions.